**Why a usage bill and a rate limit move together**

Priya manages the budget for a small translation agency that calls Claude through the API. She logs how many requests her staff send each week, yet the bill doesn't follow that count, and she can't predict when a rate limit will kick in.

Her spreadsheet tracks the wrong unit. Claude usage is measured in tokens, which are chunks of text, each paired with a numerical ID. Tokens are the unit behind both of her questions: how quickly a user reaches a rate limit, and how large an API bill turns out to be.

Priya should therefore estimate the tokens in the text her team works with instead of counting messages. Two requests can hold very different amounts of text, and even two texts of equal length can produce different token counts.